For lists, one email app in the Claude marketplace shows two tools, `createList` and `putList`. For contacts, it shows `bulkImportContactsJSON`, whose name points to importing contacts in bulk. The app that includes this group of three list and contact tools is the Constant Contact app for Claude.